**Q: Which Zoom Calendar API endpoints manage a calendar's ACL rules?**

Five operations under the acl tag do this, according to the Calendar reference in the partner-built Zoom plugin (anthropics/knowledge-work-plugins). Two work on the collection of ACL (access control list) rules for a calendar: `Listacl` lists the rules and `Insertacl` creates a new one. Three work on a single rule identified by `aclId`: `Getacl` reads it, `Patchacl` updates it and `Deleteacl` deletes it.

```
GET    /calendars/{calId}/acl           Listacl
POST   /calendars/{calId}/acl           Insertacl
GET    /calendars/{calId}/acl/{aclId}   Getacl
PATCH  /calendars/{calId}/acl/{aclId}   Patchacl
DELETE /calendars/{calId}/acl/{aclId}   Deleteacl
```

In each path, `calId` names the calendar whose rules are involved.